Users who pick "Simple" deployment skip the advanced questions and get sensible defaults, while those who pick "Advanced" are asked about load balancing strategy, caching configuration and security hardening options. That branch sits second in a four-part Claude Code slash command built on the AskUserQuestion tool. Anthropic's plugin-dev command-development skill presents it as the multi-stage interactive workflow template, with these headings:

```markdown
## Stage 1: Basic Configuration
## Stage 2: Advanced Options (Conditional)
## Stage 3: Confirmation
## Stage 4: Execute Setup
```